**Do the Ruby SDK's automatic retries fire back to back? I'm worried about hammering the Claude API right after being rate limited.**

No, the Anthropic Ruby SDK pauses between attempts. If the response has a `retry-after` header, the SDK waits for as long as that header says before sending the request again. Otherwise it uses a short exponential backoff, meaning a delay that grows from one attempt to the next.

A 429 Too Many Requests response is among the errors that the SDK retries, so this waiting rule applies to your case. With default settings there are at most two retries, making three attempts in total.